Claude for nonprofits approval does not by itself reduce the price of an existing full-priced Claude account. On a Team plan, an owner must also apply nonprofit pricing while signed in with the email address used for verification. When the person who verified isn't an owner, make them one first. Organizations on an Enterprise plan, or anyone who needs help, should contact Anthropic's support team.